**If I run my own sandboxes for Claude Managed Agents, which parts of security does Anthropic still handle?**

Self-hosted sandbox environments in Claude Managed Agents (beta) work on a shared responsibility model. Anthropic secures what it operates, and it does so in every environment: the integrity of sessions and the work queue, isolation between tenants, and agent-context minimization.

Once you host the sandbox, a second list lands on you:

- the quality and hardening of the sandbox image and runtime
- outbound network controls
- storing and rotating the environment service key
- keeping untrusted workloads apart
- handling per-session credentials
- the permissions that tools run with
- log retention and session content
- the local copies of memory stores that your worker, the process claiming work items, keeps in the sandbox